The 1-hour prompt cache cost the most of three settings in Anthropic's 20-issue triage tests when no pauses separated the turns. A Claude Fable 5.1 session averaged $3.09 USD with it, compared with $2.42 on the 5-minute cache and $2.29 on the 5-minute cache with keep-alive requests, which resend the unchanged prefix with `max_tokens: 0` every 4 minutes. Claude Fable 5.2 averaged $2.66, $2.18 and $2.23 USD in the same order.